New Look, the redesign of the chat panel and sessions list in the Claude Code extension for VS Code, has a minimum version requirement. Anthropic's changelog entry of December 7, 2026 states that it works in version 2.1.333 of the extension and in later versions.